While wiring up a package registry to accept Claude Code callers, Yusuf decodes a sample credential, sees two values listed as its intended recipients, and copies the first readable one into his configuration.

He picked `anthropic-api`, which is the wrong one. The `aud` claim of a Claude Code session token is an array of strings that always contains `anthropic-api`, so matching it says nothing about whose environment the token belongs to. For self-hosted environments (public beta on Team and Enterprise plans), the array also contains the environment ID, which has the form `ccpool_...` and equals the `ccr:pool_id` claim.

His registry must verify that `aud` contains that environment ID. This check rejects tokens issued to other organizations' environments. Yusuf can find the ID in the environment's detail dialog on the **Cloud environments** admin page at `https://claude.ai/admin-settings/cloud-environments`.